**How to lay out a Zoom backend that combines S2S OAuth and webhooks**

The partner-built Zoom plugin in Anthropic's knowledge-work-plugins repository describes a four-step architecture for pairing Server-to-Server (S2S) OAuth with webhooks. A webhook here is a call that Zoom makes to your endpoint when an event occurs.

1. **Get a token.** Have your backend request an S2S access token periodically. These tokens are minted using `account_credentials`.
2. **Call the API.** With that token, your backend makes server-side calls to Zoom REST API endpoints to create or update resources.
3. **Receive events.** Zoom calls your webhook endpoint for events, such as meeting, webinar and recording events.
4. **Verify and queue.** Your webhook handler checks that the request is authentic and then enqueues asynchronous work.

Steps 3 and 4 depend on conditions that the plugin's guide lists as hard requirements. The webhook endpoint must be public and served over HTTPS. Your handler must deal with `endpoint.url_validation`. It must also verify request signatures, follow Zoom's verification guidance, or both.

The last requirement concerns timing. The handler has to respond `200` quickly, and any heavy processing has to happen asynchronously. This matches the wording of step 4, where the handler places work in a queue after verification and does not carry out the heavy part while the request is still open.